A busy support service that sends the same system prompt to the Claude API every few seconds never lets its cached prefix expire, because every request renews the entry. Paying 2× base input price for a 1-hour cache write, instead of 1.25× for a 5-minute one, would purchase lifetime that the service never uses. As long as requests with a shared prefix begin under 5 minutes apart, the 5-minute TTL (time-to-live) is the strictly cheaper prompt caching choice.